**`capabilities.thinking.types` in the Claude Models API**

`capabilities.thinking.types` lists which thinking types a model accepts in the Claude Models API, with a `supported` boolean for each of four types. With `adaptive`, the model decides whether and how much to think. `enabled` is extended thinking with a `budget_tokens` value set by the caller. `disabled` turns thinking off. `between_tools` also turns thinking off, and any short progress updates that the model writes between tool calls come back as thinking blocks.